Beta headers are how a request on Claude Platform gains access to experimental features and new model capabilities before they become part of the standard API. One example is `mid-conversation-output-config-2026-07-01`, which per-message effort requires in order to change the effort level partway through a Messages API conversation on supported models. In the Python SDK, `client.beta.messages.create` accepts such values in its `betas` list.